**`max_tokens`, `max_completion_tokens` and the single resend**

Raising `max_tokens` or `max_completion_tokens` is the first remedy when a `response_format` request to Claude's OpenAI SDK compatibility layer ends with `finish_reason: "length"`. The output of that request should be thrown away: its JSON can be cut short or missing, and on models later than Claude 5.5 it might not match the schema. Resend once with the higher limit. A second `"length"` ending means resending should stop, and the next step is confirming that the prompt and the schema ask for identical keys and values.